A market researcher built instructions for heavy statistical work on spreadsheet exports. The trouble is that they now load when she only wants a quick look at a file, a job that another set of instructions already covers.

Anthropic's "The Complete Guide to Building Skills for Claude" treats this as a skill that triggers too often, loading for unrelated queries. One of its solutions is to add negative triggers, which are statements in the skill's `description` field about when the skill should not be used. The guide's example reads:

```yaml
description: Advanced data analysis for CSV files. Use for statistical modeling, regression, clustering. Do NOT use for simple data exploration (use data-viz skill instead).
```

The description says what the skill is for, rules out simple data exploration, and names the data-viz skill as the alternative. The researcher adds a "Do NOT use for" sentence of the same kind to her own description.